**Listing an agent's whole version history in Go**

*We've revised our Managed Agents agent many times. I'd like to walk every version from a Go script, ideally without writing a paging loop by hand. What's the idiomatic call?*

Use `client.Beta.Agents.Versions.ListAutoPaging`. In Claude Managed Agents (beta), each update that changes an agent creates a new version, and this Go SDK method returns an iterator over all versions of one agent. Advance it with `Next()`, read each item with `Current()`, and check `Err()` once the loop has finished:

```go
iter := client.Beta.Agents.Versions.ListAutoPaging(ctx, agent.ID, anthropic.BetaAgentVersionListParams{})
for iter.Next() {
    version := iter.Current()
    fmt.Printf("Version %d\n", version.Version)
}
if err := iter.Err(); err != nil {
    panic(err)
}
```

The call itself returns only the iterator, so `iter.Err()` after the loop is where you look for a failure.